The 988 Suicide & Crisis Lifeline is the crisis helpline that Claude's support guidance names for people in the United States, and it is available by call or text. For other countries, claude.findahelpline.com is the place to look. That site is a directory of services worldwide, maintained by ThroughLine, one of the organizations that partnered on Claude's crisis support guidance.